A freelance video editor named Tomasz is deciding whether a new integration is worth setting up. He wants more than a place to drop files; he wants to know which kinds of work on his clips and stills it claims to support. The Cloudinary connector's page in the Claude marketplace answers in one sentence: "The Cloudinary MCP servers enable you to upload, manage, transform, and analyze your media assets." By the listing's own account, then, the connector covers four activities: putting media in, organizing it, changing it, and analyzing it. Tomasz can weigh those four verbs against his workflow before he clicks "Add to Claude" on the listing.